A clinical professor has just added a new tool to Claude and wonders how it will learn which kinds of cases her clinic takes, where it practices, and how closely she watches student work.

For the Legal Clinic plugin, the answer is `cold-start-interview`, the professor's one-time clinic setup. The interview covers practice areas, jurisdiction and supervision style, and it includes an upload of the clinic's handbook and rules. Supervision style comes in three forms: a formal review queue, configurable flags, or a lighter-touch approach.

The skill then writes a file named `CLAUDE.md`. In practice, the professor would gather her handbook and rules, decide which of the three supervision styles matches how she runs the clinic, and go through `cold-start-interview` once.